Whether a speedup left the answers intact is something only the project's eval, its answer-quality test, can establish. Before that evidence exists, a Claude API latency change cannot be called safe, free or incapable of altering answers, even if it adds no dollars to the bill. With no eval available at all, a change remains a proposal, and each timing is marked "quality not checked". The claude-api skill applies this standard in `/claude-api latency-optimize`, where "adds no cost" is about dollars alone.